"Harbor Auctions East" is how an auction house's account appears on its cataloguing vendor's welcome screen. A C# developer is about to paste that label into the sign-in settings of a lot-sorting agent.

The agent authenticates with a workload authorization grant, which Claude Managed Agents offers in beta by request so that an agent can reach an MCP server as itself. In the `wag` credential, `aud_tenant` (`AudTenant` in C#) identifies the account on the authorization server. It accepts printable ASCII only, with no spaces, so the label can't go there. An identifier shaped like `acme-prod` fits, and the MCP server's documentation says which optional fields to set.

The `scope` field (`Scope` in C# and Go) differs. It takes OAuth scope values such as `tickets:read`, separated by spaces, but excludes scopes that Anthropic reserves. Check both values first, because these fields are immutable.